"Do I have to configure each new add-on by hand?" asks Mei-Ling Chou, who manages software for a publishing house. Her team keeps adding to a company collection, and she wants one rule for anything that nobody has configured individually.

The Claude API's Update Plugin Marketplace endpoint sets the default installation setting of a plugin marketplace, the place where Plugins live:

```
POST /v1/organizations/plugin_marketplaces/{marketplace_id}
```

Every Plugin in that marketplace without a setting of its own gets this default as its organization-wide setting. That includes Plugins added later, so next month's additions are covered without another call.

Two limits shape what Mei-Ling can expect. The endpoint is for one of the organization's own plugin marketplaces, as distinct from members' personal ones. The default also reaches only those Plugins that lack a setting of their own.